**`HookEvent`: session, prompt, turn, compaction and model events**

`HookEvent`, the union of available hook event names in the TypeScript Agent SDK, includes ten events for sessions, prompts and turns: `SessionStart`, `SessionEnd`, `Setup`, `UserPromptSubmit`, `UserPromptExpansion`, `Stop`, `StopFailure`, `Interrupt`, `Notification` and `MessageDisplay`. It also has two pre/post pairs, `PreCompact` with `PostCompact` for compaction and `PreModelSwitch` with `PostModelSwitch` for model switches.

```typescript
const sessionPromptTurnEvents: HookEvent[] = [
  "SessionStart", "SessionEnd", "Setup",
  "UserPromptSubmit", "UserPromptExpansion",
  "Stop", "StopFailure", "Interrupt",
  "Notification", "MessageDisplay",
];
const compactionAndModelEvents: HookEvent[] = [
  "PreCompact", "PostCompact", "PreModelSwitch", "PostModelSwitch",
];
```